If an advisor has not supplied their name, the draft memo is meant to keep an unfilled bracket where the name would go, so that the advisor can complete it. Where a name was given, Claude is told to enter it only as given. This rule comes from the header line of the Rebalance Rationale Memo template, part of the `portfolio-rebalance-review` skill in Anthropic's Claude for Financial Advisors plugin for Claude Cowork.